**Is the Northwind Media community content policy in Anthropic's cookbook something Anthropic actually enforces on its users?**

No. The file at capabilities/content_moderation/data/ugc/policies.md in Anthropic's claude-cookbooks GitHub repository is example data. It belongs to the content moderation recipe, which shows how to turn a written content policy into rules a program can enforce. The file is a plain-English document titled "Community Content Policy — Northwind Media," and Northwind Media is a sample company. It covers user-generated content such as news comments, forum posts and product reviews. It is neither Anthropic's own policy nor a real company's policy.